**Asked by an on-call engineer:** Our pager fires on every `retries_exhausted` idle as a terminal failure. Is it really terminal?

**Answer:** Not always. In Claude Managed Agents (beta), that stop reason says that the agent's turn failed on an error: either retries ran out, or the error can't be retried, such as a billing failure. With workflow runs (background executions of a program that the agent wrote), work can still continue:

- A run might still be running when the idle arrives.
- If a run has ended and the agent hasn't read its result, the server starts a new turn with no input from you. The session returns to `running`, so wait for the next idle.

Step in when the session stays idle. The `session.error` that came before the idle shows the cause.